A firm with its own branded PowerPoint layouts can teach them to Claude when it uses the financial services plugins in Cowork. Those plugins are starting points intended for customization, and slide layouts have a dedicated command alongside the direct edits that a firm makes to the Markdown and JSON plugin files. The command for teaching Claude the layouts is:

```
/ppt-template
```